**Who proves a defense, and how it is charted**

Because the party that raises an affirmative defense generally has to prove that defense's elements, a defense can be broken down just as a claim can. Counsel lists the elements, maps the evidence and draws up a gap list. This identical treatment of defenses and causes of action is what the element templates of the claim-chart skill call for in Anthropic's claude-for-legal repository.